Prize money is the last step an esports tournament app wants to automate. The developer wrote a function that sends winnings to players, exposed it to an agent as a custom tool (one the application runs itself), and planned to give it the same setting as every other tool.

Claude Managed Agents (beta) generally recommends the `auto` permission policy, where the server evaluates each call, but tools that can move money are an exception. A tool for payments, withdrawals, transfers or payouts should have a person approve every single call. Set its `permission_policy` to `always_ask`, which holds each call for approval, and do not use `auto` or `always_allow`.

Because the prize function is a custom tool, the app has a job of its own here. Its code must wait and send nothing until an organizer has approved that particular call.